**Comparison: a shell on your machine or a container at Anthropic**

Developers on the Claude API often ask for "a place where Claude can run commands and touch files." Two arrangements provide that, and they differ in who operates the environment.

| | Bash and text editor tools | Code execution tool |
| --- | --- | --- |
| Side | Client | Server |
| Commands | Claude emits them, and your harness executes them | Built-in bash sub-tool in the container |
| Files | Claude views, creates and edits them through your implementation | Built-in file sub-tool in the container |
| Starting point | Reference implementations from Anthropic for both tools | An Anthropic-hosted container with no client-side execution |

The harness is your own code that handles Claude's tool calls. Pick the bash tool when Claude must execute shell commands that your harness runs, and the text editor tool when Claude must read or edit files through code that you control. Pick code execution when Claude needs to run code in a sandbox and you would rather not manage one.

The container has a second role. Programmatic tool calling (PTC) runs there: Claude composes several tool calls into one script that invokes the tools as functions, in place of one round trip per call. Take a job that fetches records for forty warehouses and keeps only those that are low on stock. The script loops, filters and branches on the records itself, and just the short list returns to Claude. The tokens you spend scale with that list, not with all the records.